At a pottery studio, a Ruby terminal script asks Claude when a kiln is free, and the manager wants to add a request after seeing the first reply. The Ruby SDK's tool runner for the Claude API (beta) automates tool calls, and it can also advance one turn at a time. Its `next_message` method returns only once that turn's assistant message and tool result are in the history.

```ruby
runner = client.beta.messages.tool_runner(
  model: Anthropic::Model::CLAUDE_OPUS_5_6,
  max_tokens: 1024,
  max_iterations: 10,
  tools: [KilnSchedule.new],
  messages: [{role: "user", content: "When is kiln A free?"}]
)

message = runner.next_message
puts message.content

runner.feed_messages({role: "user", content: "Also check kiln B."})
runner.params.update(max_tokens: 2048)
runner.run_until_finished
```

Called between steps like this, `feed_messages` adds a follow-up without taking over message history; it accepts a splat, not an array. Calling it inside an `each_message` or `each_streaming` block would take over. `runner.params.update(...)` edits request parameters in place.